### Is there a special block type for tool failures?

*Claude's script called my SQL tool and the query died on a lock. I've hunted for some dedicated error message type to send and found nothing. Am I missing it?*

A normal `tool_result` does the job. For programmatic tool calling on the Claude API (Claude's code calling your tools through the code execution tool, `code_execution_20260120` or later), put the error text in `content` and reference the failed call's ID:

```json
{
  "type": "tool_result",
  "tool_use_id": "toolu_abc123",
  "content": "Error: Query timeout - table lock exceeded 30 seconds"
}
```

The running code receives this error and can handle it appropriately. As with any reply to pending programmatic calls, the user message may contain only `tool_result` blocks, so don't append an explanatory text block.